**Comparison: one Claude for Legal dashboard on three surfaces**

The dashboard template in Anthropic's claude-for-legal repository gives separate rendering rules for each place a dashboard can appear.

| Surface | What is produced | Required or optional |
|---|---|---|
| Cowork / Claude Desktop | A self-contained HTML artifact | The standard form on this surface |
| Claude Code | The same HTML written to disk, plus a markdown version | Both are produced |
| Excel | A spreadsheet following the existing Excel output spec | Optional, where it fits |

In Cowork and Claude Desktop, the artifact is a single file with inline CSS and no external dependencies, no CDN and no npm. Tables are HTML `<table>` elements carrying `data-sort` attributes with a small inline JavaScript sorter. Charts are inline SVG, or Unicode block characters for bar charts. JavaScript does sorting and filtering and nothing else.

In Claude Code, the file goes to the plugin's outputs folder:

```
~/.claude/plugins/config/claude-for-legal/<plugin>/outputs/dashboard-<topic>-<date>.html
```

The user is told to run `open <path>` on macOS or to open it in a browser. A markdown version with Unicode block charts for the summary stats accompanies it, since some users are in a terminal and won't open a browser.

Excel suits `tabular-review`, `renewal-tracker`, `entity-compliance` and anything the user will take into a meeting or share with a non-technical stakeholder. The formula-injection defense must be applied.

The HTML and Excel forms face the same threat, which is cell content controlled by an attacker. The execution surface differs: a spreadsheet formula in Excel, browser JavaScript in HTML. The template therefore describes HTML escaping as the equivalent of the formula-injection defense, and it treats a dashboard that the reviewer opens in a browser as a trust boundary.